A junior accountant opens a stored TRES Finance rollup rule, sees `balance_factor` set to -1, and cannot tell whether the rule concerns money coming in or money going out.

It concerns money going out. In a TRES rollup rule, `balance_factor = -1` is OUTFLOW and `+1` is INFLOW. The same direction appears in `subTransaction` queries as the filter `balanceFactor`, a Float that takes -1 or 1.

The tres-rollup-review skill in the TRES Finance plugin for Claude Code, which measures what a rule will match and flags mistakes, attaches a warning to this mapping: "get this right or every direction check is backwards". One such check concerns the counterparty. The skill treats a recipientIdentifier on an INFLOW rule as a config problem that should be senderIdentifier. Reading the sign wrongly would apply that check to the wrong rules.